A beekeeping co-op wants an assistant to write scripts that analyse hive-weight readings. The scripts will need libraries from public registries, and nothing in the task calls for browsing the web.

A cloud environment in Claude Managed Agents (beta) fits. An environment defines the sandbox where the agent runs. With `limited` networking and package managers allowed, code in the sandbox can reach public package registries and code hosts. In the Python SDK, pass a `name` and a `config`:

```python
from anthropic import Anthropic

client = Anthropic()

environment = client.beta.environments.create(
    name="hive-analysis-env",
    config={
        "type": "cloud",
        "networking": {"type": "limited", "allow_package_managers": True},
    },
)
```

This config lists no allowed hosts, so web search and web fetch return no pages or results in it. If the co-op later wants the agent to use those tools, it must add the needed hosts to the `allowed_hosts` list.